**How to upload a Skill and call it with the Anthropic Python SDK**

A Skill is a folder with a SKILL.md instruction file that teaches Claude a procedure. Using one on the Claude API takes two steps: upload it once, then reference it by ID.

**Step 1: Upload the folder.** Skills are stored in your workspace. You can upload one directly on the Claude Platform, or from code:

```python
import anthropic
from anthropic.lib import files_from_dir

client = anthropic.Anthropic()

skill = client.skills.create(
    display_name="Status Report Generator",
    files=files_from_dir("status-report-skill"),  # folder containing SKILL.md
)

print(skill.id)
```

The argument to `files_from_dir` is the folder that contains SKILL.md. Keep the value of `skill.id`, because future requests point to the Skill with it and do not upload the folder again.

**Step 2: Attach the Skill to a request.** The attachment goes in the `container` configuration, under a `skills` array. Each entry gives a `skill_id` and a `version`, and the entry for a Skill you uploaded has the type `"custom"`. In the call below, `activity_log` is a string that your code supplies.

```python
response = client.messages.create(
    model="claude-opus-5",
    max_tokens=4096,
    container={
        "skills": [
            {"type": "custom", "skill_id": skill.id, "version": "latest"}
        ]
    },
    tools=[
        {"type": "code_execution_20250825", "name": "code_execution"}
    ],
    messages=[
        {
            "role": "user",
            "content": f"Generate the daily status report from this activity log:\n\n{activity_log}",
        }
    ],
)
```

Leave the `tools` entry in place. Code execution is required for Skills on the API, since they run inside that tool's container.